A research lab's simulation helper lets Claude launch analysis scripts on a shared machine. One script allocated memory until the machine slowed to a crawl, and another filled the disk with intermediate files. Both were ordinary, permitted commands.

The helper relies on Claude's bash tool (`bash_20250124`), a client tool in which Claude names a command and the application runs it in a bash session it owns. Since the shell process belongs to the application, capping what it can consume is the application's job. Set resource limits on the shell process for CPU, memory and disk. One way to do so is `ulimit`.

Resource limits are a control to add on top of isolation, which means running the session in a container or virtual machine as the least-privileged user that can do the work. They sit alongside validating commands with an allowlist, logging every command and its output, and redacting secrets from output.